**Q: Which sections are mandatory in an asset-comps competitive map, and can a drug show up in several of them?**

The asset-comps synthesis phase in anthropics/life-sciences requires eight: the bottom line; one table of main rivals against the subject asset (the drug being mapped); standard-of-care baseline context; adjacent targets, meaning different targets with the same clinical outcome; a temporal projection of the landscape at expected launch; combination threat analysis; withdrawn or failed programs with their lessons; and gaps. If no withdrawn programs or gaps were found, the map says so. Each program is described once, in the section where it matters most. Elsewhere it is referred to by name, with only the point that the other section adds.